A `sessions.update()` call that carries new `agent.tools` or `agent.mcp_servers` gives one Claude Managed Agents session a replacement set of tools or MCP (Model Context Protocol) servers. The session has to be `idle` for this. What results is a session-local override: it applies to that session, while the agent object keeps the configuration it had. The session's `vault_ids`, which attach credential vaults, are create-only and are not among the things the call can replace.